The Code tab of the Claude desktop app contains Claude Code, Anthropic's coding assistant. It lets a person use Claude Code without a terminal. This option is available on a Pro, Max, Ultra, Team or Enterprise plan. The terminal version is the other route: it is installed for the command line and started with the `claude` command.